# Briefing: A Message Format for Zoom App Instances

**Subject.** In the partner-built folder of Anthropic's knowledge-work-plugins repository, the Zoom plugin's zoom-apps-sdk skill contains an example called "App Instance Communication". It covers syncing data between a Zoom App's main client instance and its meeting instance with `connect()` and `postMessage()`.

**What the channel carries.** The Zoom Apps SDK moves messages between instances as JSON strings. A sender wraps its object in `JSON.stringify` and puts the result in `payload`, and a receiver applies `JSON.parse` to `event.payload` inside an `onMessage` listener. Each message is one-to-one, with no broadcast to all meeting participants.

**Recommendation.** The skill advises defining a consistent message format. Its example has three parts: a `MessageType` constant object with four values, a `send` helper that adds a timestamp to every message, and one `onMessage` handler that branches with a `switch`.

```javascript
const MessageType = {
  REQUEST_SETTINGS: 'request-settings',
  SETTINGS: 'settings',
  STATE_UPDATE: 'state-update',
  ACTION: 'action'
};

async function send(type, data = {}) {
  await zoomSdk.postMessage({
    payload: JSON.stringify({ type, data, timestamp: Date.now() })
  });
}

zoomSdk.addEventListener('onMessage', (event) => {
  const { type, data } = JSON.parse(event.payload);

  switch (type) {
    case MessageType.REQUEST_SETTINGS:
      send(MessageType.SETTINGS, currentSettings);
      break;
    case MessageType.STATE_UPDATE:
      applyState(data);
      break;
    case MessageType.ACTION:
      handleAction(data);
      break;
  }
});
```

**Reading the handler.** A settings request is answered by sending `currentSettings` back under the `settings` type. A `state-update` message goes to `applyState`, and an `action` message goes to `handleAction`. When `send` is called without data, the `data` field defaults to an empty object.